**Why a background hook's result waits, and how to wake the session**

Suppose a background test run ends while nobody is typing in Claude Code, and Claude does not react to the result. That delay is expected for an ordinary async hook (a command hook with `"async": true`), because an idle session receives the hook's JSON response only at the next user interaction. To rouse an idle session at once, the hook has to be an `asyncRewake` hook, and it has to exit with code 2.